**Short webhook TTLs and in-memory state (MCP Events extension)**

A short TTL (time to live) lets an MCP server keep webhook subscription state entirely in memory under SEP-3415, the Model Context Protocol Events extension (created 2026-10-05, Final). That state consists of the event name, arguments, callback URL, secret and derived `id`. After a restart, clients resubscribe on their next refresh cycle. For event types backed by a durable upstream, the client's persisted cursor recovers events that occurred during the gap. Emit-only event types lose them.